One API call is enough to set the incident response agent running in Anthropic's site reliability engineering (SRE) example. The trigger is a webhook, and the Claude Managed Agents session is started from the payload that the webhook carries. This pattern is shown in the on-demand webinar titled "Cooking with Claude: Building an SRE Incident Response Agent."